The Sales plugin for Claude does not require connected tools for any of its commands. Every command works standalone, relying on web search and on what the user provides. Connecting a CRM (customer relationship management system), email and other tools makes the commands more capable; the plugin's marketplace listing says each one "gets supercharged" once those connections are in place.